**Q: Zoom Video SDK on React Native: core wrapper is just the native module, and hooks count as helpers, right?**

No. The React Native module map in the partner-built Zoom plugin for Claude, kept in Anthropic's knowledge-work-plugins repository, places the hooks inside the core wrapper. By its account, the core wrapper of the Zoom Video SDK for React Native is `native/ZoomVideoSdk` together with four provider/hooks modules:

- `ZoomVideoSdkProvider`
- `hooks/useZoom`
- `hooks/useSdkHandler`
- `hooks/useSdkEventListener`

Helpers are a separate area in the module map, made up of feature groupings like session/user helpers and audio/video/share helpers. None of the three hooks or the provider is listed under helpers.